To find out who belongs to a particular group through the Claude API, send a GET request to the group's members path under `/v1/compliance`:

```
GET /v1/compliance/groups/{group_id}/members
```

Replace `{group_id}` with the ID of the group in question. One request covers one group, so listing the members of two groups takes separate calls with different IDs. This operation is named List Compliance Group Members.